**A nightly review whose failures reach the log**

To review a repository each night at 02:00 and still see failed invocations, the job has to write its exit status somewhere you can read. The resulting log will contain quoted repository content from the findings, which calls for handling it as you handle the repository. The Claude Cookbook's scheduled reviewer, the Python Claude Agent SDK script `scheduled_review.py`, records any non-zero status as a `REVIEW-RUN-EXIT` line in `review.log` through this crontab entry:

```
0 2 * * * cd /srv/reviewer && . ./reviewer.env && flock -n -E 99 .review.lock .venv/bin/python scheduled_review.py /path/to/your/repo >> /srv/reviewer/review.log 2>&1 || echo "REVIEW-RUN-EXIT: $?" >> /srv/reviewer/review.log
```